`ANTHROPIC_FEDERATION_RULE_ID` heads the set of five variables that an Anthropic SDK reads from a GitHub Actions job to use Workload Identity Federation (WIF) with the Claude API. It holds an `fdrl_...` ID. `ANTHROPIC_ORGANIZATION_ID` holds a UUID, `ANTHROPIC_SERVICE_ACCOUNT_ID` an `svac_...` ID, and `ANTHROPIC_IDENTITY_TOKEN_FILE` the path to the saved GitHub JWT. `ANTHROPIC_WORKSPACE_ID` takes a `wrkspc_...` ID and is required when the rule covers multiple workspaces.

```yaml
env:
  ANTHROPIC_FEDERATION_RULE_ID: fdrl_...
  ANTHROPIC_ORGANIZATION_ID: 00000000-0000-0000-0000-000000000000
  ANTHROPIC_SERVICE_ACCOUNT_ID: svac_...
  ANTHROPIC_WORKSPACE_ID: wrkspc_...
  ANTHROPIC_IDENTITY_TOKEN_FILE: /tmp/gha-jwt
```